**How can I see whether work is piling up for my workers?**

*First time running Claude Managed Agents with my own sandbox. Is there some way to peek at the queue my workers poll?*

Use the work stats call, which has an SDK, a REST and a CLI form. In the Python SDK:

```python
import anthropic

client = anthropic.Anthropic()
environment_id = "env_..."  # your self-hosted environment
stats = client.beta.environments.work.stats(environment_id)
```

Over REST it is `GET /v1/environments/{id}/work/stats`, and in the `ant` CLI it is `ant beta:environments:work stats`. This is a control-plane call under the `managed-agents-2026-04-01` beta header, authenticated with `x-api-key` instead of the environment key. Run it from outside the worker host so your organization's API key isn't exposed to agent tool calls.